A tutoring app shows each lesson in a chat pane. When one model refuses partway through and another takes over, the opening paragraphs show up twice. The developer's workaround deletes the first version from the single array that feeds both the screen and the next API request.

That fix removes too much. With Resumable Messages, in beta on the Claude API under the header `resumption-2026-10-08`, the new model starts text again after the `fallback` block (the marker of the handover) when no tool result followed that text. The earlier copy should leave the display, but it must stay in `messages`, since every complete block is sent back as received.

The tutoring app can keep the two views separate. The history sent to the API retains the earlier paragraphs, and the chat pane filters them out when it renders the lesson.